The browser and security prerequisites step of the Meeting SDK 5-Minute Preflight Runbook, in the partner-built Zoom plugin of Anthropic's knowledge-work-plugins repository, has three items. An app that uses advanced media features should validate its cross-origin isolation setup (COOP/COEP) when that setup is required. Global CSS resets that break Zoom UI layouts should be avoided. Page overlays and z-index values must not hide the container that holds the meeting.